A nightly job applies Claude's Slack settings from a repository, but people keep editing channels during the day. The fix should stop most of those manual changes and leave the job's API requests working. It should also prevent anyone from turning Claude on by hand in a channel. Claude Tag read-only mode does this, and an organization owner is the person who turns it on. The job itself calls the Claude Tag API, which is in beta and available only to Claude Enterprise organizations.